**Porting notes: the MCP tunnel certificate steps, from bash to PowerShell**

The MCP tunnels quickstart for Claude Platform (research preview) has a macOS/Linux version and a Windows PowerShell version. These notes separate what stays fixed from what changes.

**Identical on both.** OpenSSL produces two RSA 2048 certificates. The certificate authority (CA) has the subject `/CN=mcp-tunnel-ca`, lasts 3650 days, and lives in `data/ca.crt` with its key in `data/ca.key`. The server certificate, `data/tls.crt` with key `data/tls.key`, is signed by that CA and lasts 90 days. The tunnel's proxy terminates inner TLS with it.

**Directory and variables.** Bash creates the layout with `mkdir -p mcp-tunnel/{config,data}` and uses `export` for `TUNNEL_DOMAIN` and `TUNNEL_TOKEN`. PowerShell does this:

```powershell
New-Item -ItemType Directory -Force -Path mcp-tunnel/config, mcp-tunnel/data | Out-Null
Set-Location mcp-tunnel
$env:TUNNEL_DOMAIN = "YOUR_TUNNEL_DOMAIN_HERE"
$env:TUNNEL_TOKEN  = "eyJ..."
```

**Extension file.** `data/tls.ext` holds three settings, and its `subjectAltName` lists the tunnel domain along with the wildcard beneath it. Where bash writes `${TUNNEL_DOMAIN}`, PowerShell writes `$env:TUNNEL_DOMAIN`:

```powershell
@"
subjectAltName = DNS:$env:TUNNEL_DOMAIN,DNS:*.$env:TUNNEL_DOMAIN
authorityKeyIdentifier = keyid,issuer
extendedKeyUsage = serverAuth
"@ | Set-Content -NoNewline -Encoding ascii -Path data/tls.ext
```

**Signing.** The certificate signing request (CSR) goes to `/tmp/server.csr` on macOS/Linux and to `data/server.csr` on Windows. Backticks replace backslashes at the line ends:

```powershell
openssl req -newkey rsa:2048 -nodes `
  -keyout data/tls.key -out data/server.csr `
  -subj "/CN=$env:TUNNEL_DOMAIN"
openssl x509 -req -in data/server.csr `
  -CA data/ca.crt -CAkey data/ca.key -CAcreateserial `
  -out data/tls.crt -days 90 -extfile data/tls.ext
```

**Dropped step.** The bash version finishes with `chmod 644 data/tls.key`. The PowerShell version has no `chmod` command.